**Briefing: what a non-lawyer hears before filing a regulatory comment**

Non-lawyers using the `comments` skill, part of the regulatory-legal plugin in Anthropic's claude-for-legal repository, receive a warning before a "filing" decision is logged or a draft is produced for submission to a regulator.

**The warning.** The skill states that submitting a comment or response to a regulator has legal consequences. In its words: "It's a public statement of the company's position, it's on the record in the rulemaking or enforcement matter, and positions taken here bind the company and can be used against it in subsequent proceedings." It then asks whether the user has reviewed the matter with an attorney.

**The brief.** A user who answers no is given a brief to bring to an attorney. It covers five things:

- the rulemaking or inquiry, identified by regulator, docket and deadline
- what the proposed comment or response says, and on what sections
- open questions and whatever is unresolved
- what could go wrong
- what to ask the attorney

**Risks and questions.** Under what could go wrong, the skill names adverse admissions, inconsistent prior positions and coordination-of-comment concerns with trade associations. The suggested questions are whether to file at all, whether to file jointly through a trade group, and whether there are positions the company should not take.

**Finding counsel.** According to the skill, the professional regulator's referral service is the fastest starting point. That means the state bar in the US, the SRA or Bar Standards Board in England & Wales, the Law Society in Scotland, Northern Ireland, Ireland, Canada or Australia, or the equivalent in the user's jurisdiction.